# Worked example: following a session from plan to task list

This example traces tool results in a TypeScript Agent SDK application running Claude Sonnet 4.6. That model has the Task tools by default on Claude Code v2.1.268 and later (SDK v0.3.268 onward), as do Claude Opus 4.7, Claude Haiku 4.5 and earlier models; other models need an opt-in. All values are illustrative.

**Step 1: Claude leaves plan mode.** `ExitPlanMode` returns the plan state:

```typescript
const exited = { plan: "Add a CSV export, then test it.", isAgent: false };
```

`plan` is a string or `null`, and `isAgent` is a boolean. The output may also contain `filePath`, `hasTaskTool`, `planWasEdited`, `awaitingLeaderApproval` and `requestId`.

**Step 2: Claude creates a task.**

```typescript
const created = {
  task: { id: "1", subject: "Add CSV export", description: "Export the report table" },
};
```

The `TaskCreate` result carries the assigned `id` and the `subject`. The saved `description` appears on Claude Code v2.1.317 or later. The interface displays `task.description` and falls back to the streamed `tool_use` input if the field is missing.

**Step 3: Claude starts work.**

```typescript
const updated = {
  success: true,
  taskId: "1",
  updatedFields: ["status"],
  statusChange: { from: "pending", to: "in_progress" },
};
```

In `TaskUpdateOutput`, `updatedFields` lists what changed. `statusChange` and `error` are both optional.

**Step 4: Claude lists the tasks.**

```typescript
const listed = {
  tasks: [{ id: "1", subject: "Add CSV export", status: "in_progress", blockedBy: [] }],
};
```

`TaskList` gives a snapshot of all tasks in the current list. Each item has `id`, `subject`, `status` and `blockedBy`, and it may have `owner`. The description from step 2 is not repeated here, because list items have neither `description` nor `blocks`; those two fields belong to `TaskGet` output.